**Q: Every time I analyze the same datasets with my Claude-based helper, I re-describe their quirks. What would memory add here?**

With Claude's memory and context management, a data analysis helper can remember dataset patterns and anomalies, so those quirks carry over between sessions. It can also store the analysis techniques that work well and build domain-specific insights over time. The mechanism is the memory tool (`memory_20250818`), which lets Claude write down what it learns in files under the `/memories` directory and refer back to them later. Context editing complements it by automatically managing context during long sessions. The Claude Cookbook notebook on memory and context management (published May 22, 2025) names Claude Opus 4.1 (`claude-opus-4-1`) and Claude Sonnet 4.6 (`claude-sonnet-4-6`) as supported for this use case.